Access Transparency is a permanent setting once enabled: nobody can turn it off afterward. Its job is to record occasions when Anthropic personnel access the data that it covers. It matters when setting up Enterprise Frontier Safeguards (beta) on Claude Platform, since turning on EFS for a workspace turns it on there. Your Anthropic account team can tell you which of your organizations and workspaces have Access Transparency.